To repair a Claude Code skill or command whose shell command was rejected for unprintable characters, read the last line of the error. A line such as `build.sh --target�dist` marks the position of the offending character with `�`, here between `--target` and `dist`. Remove what each mark stands for, checking substituted arguments and options as well as the skill or command file. This quoted command ends the error `No shell command in <name> was run`, which the Bash and PowerShell tools can both trigger.